A server whose sole job is polling other systems is what results when a Model Context Protocol (MCP) server hides an existing workflow API behind one tool call that keeps polling until a result arrives. The approach applies only where active task polling is not required. It carries an implementation cost that the MCP tasks proposal, SEP-1686, created on 2025-10-20, considered undesirable.